**Briefing: reported results from Factory's Claude-powered Droids**

**The company.** Factory was founded in 2023 with the mission of bringing autonomy to software engineering. Its products are Droids, AI-powered systems that run on Claude and automate labor-intensive tasks across the software development lifecycle.

**The customers.** Factory works with enterprises. A typical customer organization has hundreds to thousands of engineers.

**A representative product.** One of Factory's key products is the Review Droid, which automates code review using Claude. It analyzes pull requests, supplies context for them, writes inline comments and helps the other reviewers follow what has changed.

**The results.** Anthropic's Factory case study gives the following figures for the Droids:

- **Total time saved:** Factory estimated approximately 550,000 hours of development time across all of its customers.
- **Time saved per organization:** about 2,300 hours on average.
- **Cycle time:** the average saving translated to a 20% reduction in development cycle time.
- **Code churn:** the case study reported a 3x reduction.
- **Money:** customers saved millions of dollars across the software development lifecycle, according to the case study.

**How to read the figures.** The 550,000-hour number is a total for Factory's whole customer base, while the 2,300-hour number is an average for a single organization, so the two describe different scopes. The total is Factory's estimate and is stated as approximate. The figures apply to Factory's Droids collectively and are not broken out for the Review Droid or any other single product.